Pointing a new Claude Platform workspace at your own bucket takes two fields in the Admin API creation request when the workspace uses Enterprise Frontier Safeguards (EFS). Both should name a single bucket, because a mismatch can stop delivery of Safety Cases and of Transcripts, the readable prompt and response copies. Those fields are `safeguards_storage` and `transcripts_storage`. A company with a customer-managed key adds a third, `external_key_id`, and can't undo the key's attachment afterward.